**Does the Prior Auth Review skill stop at code lookups?**

*My colleague told me that Claude's Prior Auth Review sample skill only checks codes and registries, so I'd still get nothing on medical necessity. Is that right?*

Your colleague described only the first half. The Prior Auth Review sample skill starts with initial checks, which include the NPI Physician Registry, ICD-10 Lookup, the CMS Coverage Database and CPT Codes, and which a human reviewer is to verify. Two more steps follow. The skill extracts clinical data from the request packet to summarize the argument for medical necessity, and it confirms that all the required documentation is present.